In a car-rental company's damage-report summarizer, the final thread started just after the slowest branch office's thread finished. To the developer, the cause of the delay looks settled: one slow office held everything up.

The timestamps don't establish that. In a dynamic workflow run on Claude Managed Agents (beta), the agent writes the workflow that governs phases and threads, and event timings reveal when each of them ran while omitting what the workflow made them wait for. An apparent cause in the timings therefore doesn't replace reading the workflow before changing the agent or the client code.

Once the work is done, the developer sends a `user.message` in that session, which is a paid turn:

```text
Print the workflow that you started the run with, word for word, in one code block. Do not start another run.
```

The reply is the agent's copy, to be checked by its phase names against `workflow_run.created`.